Someone recording terminal demos for a language-learning startup wants plain, uncolored text on screen, while a teammate notices that colors vanish when output is piped to another program. Both observations follow from how the `ant` CLI for the Claude API handles color. By default, standard output is colored only when it goes to a terminal.

Two global flags change that. `--no-color` turns color off and `--color` turns it on:

```bash
ant models list --format json --no-color
ant models list --format json --color | cat
```

Environment variables interact with these flags in a specific order. Either flag overrides `NO_COLOR`, so `--color` works even when that variable is set. Neither flag overrides `FORCE_COLOR`, which is worth checking if the demo recording still shows color after `--no-color` is added.